Explore and your Claude profile are separate places for artifacts. Adding an artifact to a Claude profile, which is available on Ultra plans while profiles are in beta, doesn't put that artifact on Explore. Anthropic may still feature it on Explore. Adding it does make the artifact public, even when the profile is private.